A sailing route planner on the Claude Messages API already replies to its slow weather-simulation tool call with a `tool_result` block whose `status` is `"running"`. The developer wonders what Claude should do after it has finished everything else and the simulation still isn't back, and starts sketching a custom "sleep" function.

No custom function is needed. The async tools launch of December 9, 2026 introduced a wait tool, which the application declares in `tools`. Claude calls it when it has nothing else to do or say until a tool result arrives. The application then sends the simulation's result once it's ready.

If the editor doesn't recognize the async tool types, the fix is to update to the latest version of the SDK. Async tools depend on platform and model; on the Claude API, a model's `capabilities.async_tools.supported` value in the Models API shows support.